**Decision guide: which number answers a usage question about unified Claude on a Team plan**

Team organizations that use the new unified Claude experience, which joins chat and Cowork in one conversation, have an extra reporting line called Chat and Cowork unified. The right figure depends on the question.

**"What did chat and Cowork cost, or how many tokens or messages did they use?"** Sum three lines: Chat, Cowork, and Chat and Cowork unified. Leaving out the third makes the total appear to shrink as members gain unified access.

**"How many people were active?"** Take the overall active users count. Adding products together overcounts, because one person can be active in several of them.

**"How many members were active in the unified experience?"** Pick "Chat and Cowork unified" in the Active members chart of the analytics dashboard.

**"Which models account for unified spend?"** Pick the same option in Spend by model. Total spend also lists it as a separate line. Both depend on usage credits, the billing for work beyond a member's seat allowance, since spend charts appear only when credits are on.

**"Where does the Cowork desktop app usage of a member with unified access appear?"** Look under Chat and Cowork unified. The line covers that app along with the member's chats and cloud sessions.

**"Where is Claude Code or Claude in Chrome?"** Each is still reported under its own product name. The unified line absorbs chat and Cowork only, and other products keep their lines.